What was found? Which requirement did it violate? How many parts are involved? Where are those parts physically located? These four questions must all be answered when something fails to meet its requirement, and the fourth, called containment, spans five places, each with its own action and its own urgency. In the claude-for-manufacturing plugin from Anthropic's claude-plugins-official repository, the formal record that answers them is the nonconformance report, or NCR, whose shape is set by the plugin's NCR contract.